# `iosSimulatorEnabled` in Claude Desktop on 3P

`iosSimulatorEnabled`, when set to `true`, shows the **iOS Simulator** pane in Code in Claude Desktop on third-party (3P). It also gives Claude tools that build iOS apps, launch them in the simulator, and tap and type in them. The key is off by default and works on Macs that run macOS 15 or later and have Xcode. The simulator tools run outside the sandbox that Claude Desktop turns on, so `allowedEgressHosts`, `allowedWorkspaceFolders`, and `blockReadsOutsideWorkingDirectories` don't limit them. A build runs the project's own scripts, and the simulator uses the Mac's network and can open files in the user's home folder.